**Q: Chainguard's Mythos harness is basically a static code scanner, right?**

No. Chainguard's harness, which Mythos uses to hunt for exploitable vulnerabilities, tests a running copy of the application instead of just static code. Chainguard's Claude Marketplace listing describes it as "Built for the bugs that live at runtime." The company says that testing a live build surfaces logic flaws, injection and resource exhaustion problems that only show up in context. So the target of a run is the application while it executes, and the three bug classes named are the ones Chainguard claims this approach brings to light.